Starting a call by clicking in a CRM's account or contact table is one of four scenarios that the Zoom plugin for Claude rates as high-value. The others are syncing the disposition and notes after a call, following up by SMS with status tracking, and giving supervisors real-time dashboards fed by webhook updates. All four appear in the plugin's guide "Zoom Phone Smart Embed CRM Integration", which the partner-built plugin ships in the anthropics/knowledge-work-plugins repository on GitHub.